# Readiness Checklist: Making Auto-Accept the Default in Claude Code

The Build stage of Anthropic's AI-native SDLC playbook (August 21, 2026) opens with this statement: "Nothing is implemented without an accepted plan. Institutional knowledge becomes files the agent reads, and the guardrails run as code rather than as habits." Auto mode, in which Claude applies every change in an approved plan without asking at each edit, depends on those ideas. This checklist collects the playbook's conditions.

**Has the plan been approved?** The engineer iterates on it first and approves it once satisfied.

**Have the guardrails matured?**
- A tuned `CLAUDE.md` is in place. This file supplies a new joiner's context: conventions, commands, architecture and the errors the team sees most. The agent reads it as each session starts, and the whole team updates it whenever a mistake occurs. It has no prerequisites; a repo, Claude Code and one engineer with good knowledge of the codebase are enough.
- Skills encode policy.
- Hooks block unsafe actions.
- Claude can run the test suite.

**Is the work routine?**
- The `spec.md` (the requirements and design spec) is tight.
- The blast radius is small.
- Existing tests already cover the code.

**How is planning performing?** The playbook's indicators for its plan mode play describe the planning step that precedes auto mode. Leading measures are the proportion of changes that merge on the first implementation pass and the time between plan approval and a merged PR. Lagging measures are rework cycles per change, taken from PR metadata, and the rate at which the merged diff still matches the committed `plan.md`.